Looking up Coinbase products and market prices in Claude is the job of six tools that share the prefix `coinbase_products_`. In alphabetical order, they are `coinbase_products_best_bid_ask`, `coinbase_products_book`, `coinbase_products_candles`, `coinbase_products_get`, `coinbase_products_list` and `coinbase_products_ticker`. The six make up the product and market data group of the Coinbase connector, the read-only integration in the Claude marketplace that also lets users view their Coinbase account.